**Getting a roadmap in, with or without a tracker**

A screenshot, a spreadsheet, a table, a list or a prose description will all serve as a starting roadmap when no project management tool is connected; Claude is instructed to ask the user to describe, paste or upload it. A connected project tracker changes the approach. Claude then pulls the items along with statuses, assignees and dates, picks out what is overdue, at risk or recently completed, and points to anything lacking a clear owner or date. Both paths form the first step of the roadmap-update skill in Anthropic's Product Management plugin.